**Q: Links in my MCP app widget do nothing. `<a target="_blank">` is dead, and so is `window.open`. Fix?**

Call `app.openLink({url})`. An MCP app widget runs in an iframe, and the iframe's sandbox attribute blocks both `window.open` and `<a target="_blank">`. Widgets cannot open popups or navigate directly.

The `build-mcp-app` skill, part of the `mcp-server-dev` plugin in anthropics/claude-plugins-official, states that `openLink` is required for any outbound navigation. It is a method of the `App` class from `@modelcontextprotocol/ext-apps`, it goes from the widget to the host (the chat application rendering the iframe), and it opens the URL in a new tab.